`outcome.md` and `evals/` stand as first-class files in the build kit that the launch-your-agent skill produces, rather than being prompt text. The skill's reason lies in the Claude Managed Agents architecture. Brain, hands and session account for the model with its harness, the sandboxed execution environment and the persistent event log, but the skill identifies one further component that Claude Managed Agents contributes on top of those three. That extra component is the Outcome grader.